**Q: I've handled plenty of Office crashes, but not with Claude for M365 involved. Is there a recommended sequence of logs to check, and does it apply to users who aren't on Windows?**

Start from the time of the problem and work through the records in this order:

1. The user's report and the Claude transcript (More options, then Download Transcript).
2. Reliability Monitor, for a daily crash and hang timeline.
3. Event Viewer, to tell a crash from a hang.
4. Windows Error Reporting files.
5. The Office Telemetry Log, which records only after the `EnableLogging` policy is on.
6. Your OpenTelemetry collector, which can hold traces of what Claude did in each turn.

The Windows and Office records (steps 2 through 5) exist on Windows only, so they are unavailable for users on other platforms.